A number, a list and two pieces of text can all come back in the same classification from Claude. In Python, a Pydantic model declares each with its own type:

```python
from pydantic import BaseModel


class Classification(BaseModel):
    category: str
    confidence: float
    tags: list[str]
    sentiment: str
```

The score is a `float`, the tags form a `list[str]`, and the category and sentiment are each a `str`. Passing this class as `output_format` to the Python SDK's `client.messages.parse()` uses structured outputs, the Claude Platform feature that makes the response follow the schema supplied.